One list, `GET /v1/compliance/apps/sessions/remote`, mixes sessions from several products for a Claude Enterprise organization, so a Compliance API client needs a way to tell them apart. Slack-started Claude Tag sessions are labeled `claude_tag`, and sessions from the new projects experience are labeled `claude_projects`. Cloud Cowork sessions are labeled `cowork_remote`, whether they came from claude.ai web, mobile or a scheduled task's cloud run. The label lives in `product_surface`, which may also be `null`.